**What belongs on my to-do list for February 5, 2027, if all our Access Transparency log checks go through `axt-verify`?**

Nothing. On that date, checkpoints from Anthropic's Access Transparency transparency log (beta), the signed statements that commit to every log entry, begin to carry an ML-DSA-65 signature next to the ECDSA one. The `axt-verify` tool checks the signatures from the keys built into the release you run, so the extra signature line requires no action from you.

The preparation work for that date applies to people who maintain their own verifier. Also keep this event separate from a replacement of the ECDSA key: when a new key replaces it, you upgrade `axt-verify` on the switch date, because a release without the key in use fails with exit status `1`.